Managed Agents is the API listed as supporting dynamic workflows. Its status for the feature is beta, and its model coverage is all models. Dynamic workflows let the agent in a Claude Managed Agents session write a workflow, which is a program that runs many agents and combines their results, and start workflow runs that the server executes in the background. The `managed-agents-2026-04-01` beta header is required.